**Q: Checking once whether a call already has a result should be plenty, surely? I do it when the tool-use event comes in. Python client, Claude Managed Agents session with async tools.**

Anthropic's example client checks twice and expects a third check from you. It keeps `closed`, a set of call IDs that have a result:

```python
if event.type == "user.custom_tool_result":
    closed.add(event.custom_tool_use_id)
elif event.type in ("agent.tool_result", "user.tool_result"):
    closed.add(event.tool_use_id)
elif event.type == "agent.mcp_tool_result":
    closed.add(event.mcp_tool_use_id)
```

The first lookup happens when a tool-use event arrives, and the second when the server echoes a `user.tool_confirmation`. Your custom tool code should test `call.id` against `closed` again before any step that can't be undone. A result can appear before you send yours: an agent script can send one itself if its calls can use a credential that the API accepts for that.